A community radio station wants a history page for its playlist-archiving agent. Recent actions display the rule that applied, while the oldest rows show "unknown".

Those rows can be filled in. Claude Managed Agents names the permission policy behind each tool call in the tool-use event's `evaluation` object, but events recorded before that field existed lack it. On such events, read `evaluated_permission: "allow"` as the `always_allow` policy and `"ask"` as the `always_ask` policy. In Python, with the event as a dict:

```python
LEGACY = {"allow": "always_allow", "ask": "always_ask"}

def policy_of(event):
    evaluation = event.get("evaluation")
    if evaluation:
        return evaluation["type"]
    return LEGACY.get(event.get("evaluated_permission"))
```

The mapping leaves out `"deny"` on purpose. A denial with no `evaluation` arises when the agent named a tool that isn't enabled in the session, and then no policy was evaluated.